**An automatic top-up with the wrong trigger**

A farming cooperative has an agent summarize soil reports for 600 fields. A helper script adds spending room every time the job pauses, on the assumption that a pause always means the money ran out.

That assumption goes beyond what Claude Managed Agents (beta) reports. For a workflow run, the execution of a program the agent writes to run many agents, `workflow_run.status_idle` means the run paused. The session's budget is one example of a cause, and the event doesn't say why.

Coverage also differs by cause. A pause at the budget sends the event, while a pause after an interrupt might send none, so silence doesn't prove the run is working. The script should treat the event as "paused" and nothing more. Raising or removing the budget makes the run go again, unless an interrupt paused it too.